`sub`, `iat` and `exp` are the required claims for any JWT presented to Workload Identity Federation on Claude Platform. For `sub`, the required-claims check asks only that it be present. `iat` must be present and must not lie in the future, whereas `exp` must be present and must lie in the future. When Anthropic evaluates `exp`, `nbf` and `iat` at exchange time, it grants a 30-second leeway to absorb clock skew.